# Decision guide: which managed settings for Claude Code, with or without Claude Desktop?

Organizations that administer Claude Code from the Enterprise Admin Console often want developers' computers tied to the organization. The right managed settings depend on one question: does the computer also run Claude Desktop on your provider?

**No, it runs Claude Code only.** You can require the sign-in. Turn on sign-in from Claude Code first. Then deploy these keys as one small file if you removed your managed settings, or add them to the managed settings you kept:

```json
{
  "forceLoginOrgUUID": "xxxxxxxx-xxxx-xxxx-xxxx-xxxxxxxxxxxx",
  "enforceAnthropicSignIn": true,
  "requiredMinimumVersion": "2.1.336"
}
```

**Yes, it also runs Claude Desktop on your provider.** Leave out `enforceAnthropicSignIn` and `requiredMinimumVersion`. The version key is risky because Claude Desktop carries its own copy of Claude Code, which updates only along with Claude Desktop. For as long as that copy is older than your minimum, no Claude Desktop session starts. Deploy this pair instead:

```json
{
  "forceLoginOrgUUID": "xxxxxxxx-xxxx-xxxx-xxxx-xxxxxxxxxxxx",
  "parentSettingsBehavior": "merge"
}
```

Include `parentSettingsBehavior`. Without it, Claude Code ignores the settings that Claude Desktop hands to its sessions, and the sandbox for Code sessions is one of them.

**What the second choice gives up.** Such a computer refuses other organizations, but the sign-in remains optional. `forceLoginOrgUUID` makes a computer follow your console and goes no further, so a developer who never signed in, or who signed out with `claude auth logout`, is still able to start a session on a cloud provider.

In both cases, have developers remove their Anthropic API keys beforehand, and keep `allowedAdminConsoleOrgUUIDs` in place of `forceLoginOrgUUID` on computers that use it.